The cache diagnostics feature of the Claude API answers one troubleshooting question: why did this request miss the prompt cache? It relates to prompt caching, the feature that developers use through `cache_control`, but it has a documentation page of its own at `https://platform.claude.com/docs/en/build-with-claude/cache-diagnostics.md`. That page describes how to find the cause of a miss and covers any beta header that cache diagnostics needs, so it is worth reading before writing the request.